Board-game publishers upload a rulebook PDF to a Claude app and get back a one-page HTML cheat sheet. The developer building the app's eval has been listing both files together in one place for each test case.

The claude-api skill's eval format separates them by role. A file that the case consumes is an input artifact, so the rulebook belongs in an `attachments` array on that case's row in `results.jsonl`. A file that the model produces is an output artifact, so the cheat sheet belongs in an `attachments` array on the trace turn that produced it.

```json
"attachments": [{"kind":"pdf","ref":"baseline/inputs/case_3.pdf","alt":"source doc"}]
```

```json
{"role":"assistant","content":"...","attachments":[{"kind":"html","ref":"baseline/out/case_3.html"}]}
```

The first snippet goes on the results row, and the second is a turn in the trace. Both `ref` paths are relative to the flow root, `.claude/hillclimb/<flow>/`.